**I run IT for a mid-sized company. What's the actual problem with letting each employee approve every MCP server themselves?**

Per-server approval causes two problems in an enterprise. It creates friction, since employees must authorize each Model Context Protocol (MCP) server individually. It also bypasses security controls you already have: enterprise environments often run a centralized identity provider (IdP) that enforces policy across all applications, and individual authorizations go around it.

The core MCP authorization pattern, where a user interactively grants a client access, doesn't fit this environment. The extensions in the modelcontextprotocol/ext-auth repository address the gap, and Enterprise-Managed Authorization is the one that routes employee access to MCP servers through the organization's IdP. It needs explicit support from the MCP client.